`model`, in the rows of `GET /v1/organizations/analytics/usage_report`, names the model that produced the usage or cost. The endpoint is the legacy Claude API usage report for Claude Enterprise organizations and needs a `read:analytics` key. The value is written in the form that the `models[]` filter accepts, for example `claude-opus-5-5`. It is null unless `model` is in `group_by[]`, and it can be null on grouped rows not attributed to a specific model.

```bash
curl -G https://api.anthropic.com/v1/organizations/analytics/usage_report \
    -H 'anthropic-version: 2026-10-21' \
    -H "Authorization: Bearer $ANTHROPIC_API_KEY" \
    -d 'starting_at=2026-09-01T00:00:00Z' \
    -d 'models[]=claude-opus-5-5'
```